# Reference card: identifiers to replace when leaving Claude Haiku 3 and Claude Haiku 3.5

Claude Haiku 3 and Claude Haiku 3.5 are retired on three platforms: the Claude API, Amazon Bedrock, and Claude Models on Google Cloud (Google managed). Messages API code that still names either model has to move. This card lists the strings that change when the destination is Claude Haiku 5.5.

| String in old code | What it identifies | Replacement for Claude Haiku 5.5 |
|---|---|---|
| `claude-3-haiku-20240307` | Claude Haiku 3 | `claude-haiku-5-5` |
| `claude-3-5-haiku-20241022` | Claude Haiku 3.5 | `claude-haiku-5-5` |
| `claude-3-5-haiku-latest` | Alias of `claude-3-5-haiku-20241022` | `claude-haiku-5-5` |
| `claude-3-5-haiku@20241022` | Claude Haiku 3.5 on Claude Models on Google Cloud (Google managed) | `claude-haiku-5-5` |
| `code_execution_20250522` | Python-only version of the code execution tool | `code_execution_20250825` or a later version |

**Reading the first four rows.** All four model strings lead to one value. The Google Cloud string puts `@` before the date, so a search for the hyphenated form alone misses it.

**Amazon Bedrock.** The table has no Bedrock row. For that platform, look up the Claude Haiku 5.5 model ID listed for Amazon Bedrock and use it.

**Reading the last row.** It matters only to requests that declare the code execution tool. The versions Claude Haiku 5.5 accepts begin at `code_execution_20250825`, and the Python-only version predates that.

With the model string replaced, a minimal Claude API request body looks like this:

```json
{
  "model": "claude-haiku-5-5",
  "max_tokens": 16000,
  "messages": [{ "role": "user", "content": "..." }]
}
```